**Onboarding memo: the blocks that our Claude API agent receives**

Welcome to the team. Our agent calls the Claude API with thinking and tools, and most of your first tickets will touch the code that reads response blocks. Here are the kinds to recognize.

Thinking blocks come first, but they have a sibling. A response can also include redacted thinking blocks, so a handler written for ordinary thinking blocks alone is unfinished. Anthropic documents four aspects of these blocks: their summaries, their signatures, their behavior when streamed, and the way to send them back.

Sending back matters in the tool loop, the cycle in which Claude asks for a tool, our code runs it, and a further request continues the work. When thinking is part of that loop, specific thinking-related blocks have to go back to the API. Where thinking appears in the loop is also a matter of documented rules, so please don't infer positions from a handful of logged responses.

Progress updates are the third kind. They too arrive as blocks, with their own rules for where they sit and how they stream. Keep two cautions in mind. Some Claude models write progress updates and others do not, so their presence depends on the model that we call, and their absence is not in itself a bug. A response can also stop early, and any code that reads progress updates needs to handle that case.

When you open a ticket about blocks, record the model and the kind of block involved.